An electrician buys from several branches of one supplier, and each receipt prints the name a little differently. The latest reads "ACME SUPPLY #4412". She does not want her books to fill with near-identical names.

The ap-processor skill in Anthropic's Small Business plugin treats this as a real hazard. Creating a new vendor record for every branch number or formatting variant splits the history that makes future coding (assigning bills to accounts) automatic. It also makes the AP aging report, the list of unpaid bills by age, wrong.

Claude's instructions under the skill run in order. Fuzzy-match the name against existing vendors first, meaning look for close rather than exact matches. Propose the match to the owner. Create a record only when the owner confirms that the vendor is genuinely new.